# Images, coordinates and webpages on Claude Opus 5.6: a reference with commentary

## Image limits

| Limit | Claude Opus 4.6, 4.5, 4.1 | Claude Opus 5.6 |
|---|---|---|
| Long edge | 1,568 pixels | 2,576 pixels |
| Visual tokens | 1,568 | 4,784 |

The long edge is the longer side of an image. High-resolution support on Claude Opus 5.6 turns on by itself, so an application that changes only the model gets the larger limits.

## Effect on cost

Extra resolution uses extra tokens. An image at full resolution can take about three times as many on Claude Opus 5.6 as on those older models. An application that doesn't need the added detail should downsample the image before it sends the request.

## Effect on coordinates

Some applications ask the model for a point or a bounding box, meaning a rectangle around an object, and then rescale the answer in their own code. That arithmetic has to use the limits of the model that answered. For Claude Opus 5.6, those are 2,576 pixels and 4,784 visual tokens. Code that still assumes 1,568 can place points and boxes in the wrong spot, even though the API request itself succeeds.

## Tasks inside webpages

Claude Opus 5.6 works with the browser use tool, which is meant for tasks performed within webpages. This support is a change for teams arriving from Claude Opus 4.7, 4.6, 4.5 or 4.1. A team on Claude Opus 4.6, 4.5 or 4.1 therefore gains both the tool and the higher image limits in one migration.